**What response format should I request from Claude for a yes/no moderation decision?**

*My code has to act on the result, so free-form prose won't work.*

Ask for a JSON object and nothing else. The binary moderation prompt in Anthropic's Python example ends with this text, where the braces are doubled because it sits in an f-string:

```text
Respond with ONLY a JSON object, using the format below:
{{
"violation": <Boolean field denoting whether the message should be moderated>,
"categories": [Comma-separated list of violated categories],
"explanation": [Optional. Only include if there is a violation.]
}}
Do not include markdown formatting or code fences in your response.
```

`violation` is the Boolean verdict, `categories` lists what the message violated, and `explanation` is optional and requested only for violations. The closing sentence asks for bare JSON, which the example passes directly to `json.loads`.